**Comparison: nda-review with matter workspaces off and on**

The nda-review skill belongs to the commercial-legal plugin in Anthropic's claude-for-legal repository and rates inbound NDAs GREEN, YELLOW or RED. It carries the setting `user-invocable: false`, so it enters a session through the `/commercial-legal:review` command, which loads it upon detecting an NDA. Its instructions open with matter context: Claude checks the `## Matter workspaces` section of the practice-level CLAUDE.md, the plugin's configuration file, to learn whether work is organized by individual matter.

| | `Enabled` is `✗` | Workspaces enabled |
|---|---|---|
| Default | The default for in-house users | Not the in-house default |
| Context used | Practice-level context | The active matter's `matter.md`, loaded for context and overrides |
| Matter question | Skipped, and the matter machinery is invisible | Asked when no matter is active |
| Outputs | The matter-folder rule is skipped | Written to the matter folder |
| Other matters' files | The rule is skipped with the rest | Never read unless `Cross-matter context` is `on` |

With workspaces enabled and no active matter, Claude asks:

> Which matter is this for? Run `/commercial-legal:matter-workspace switch <slug>` or say `practice-level`.

The user therefore has two ways to answer: switch to a matter by its slug, or choose practice-level context. The matter folder that receives outputs has this path, where `<matter-slug>` identifies the matter:

```
~/.claude/plugins/config/claude-for-legal/commercial-legal/matters/<matter-slug>/
```